Summarization style is adjustable when Claude summarizes legal documents, and the adjustment is made by editing the prompt. Anthropic names three dimensions that the prompt's details can steer: how verbose the summary is, how much technical terminology it uses, and whether it treats the document at a higher or lower level. In Anthropic's Python example, which sends a sublease agreement to Claude Opus 5.6 through the Claude API, the prompt text is the place to add such directions.